An Entra application that your organization owns is the way to limit the AWS role in a Bedrock direct deployment of Claude for M365, the path where Claude's Office add-ins call Amazon Bedrock using Microsoft Entra ID tokens. Move Bedrock to such an application when some users of Anthropic's Microsoft Entra application should not be able to assume the role. The limit takes effect only once every application ID listed in the role's trust policy requires assignment. For that reason the migration ends by removing Anthropic's application ID from the trust policy and from the identity provider's client ID list.